**Q: Okay, this is driving me a bit nuts. On my Mac, my `ProxyCommand` runs perfectly in the terminal, but an SSH session in Claude Desktop fails with the same config. Shouldn't they see the same environment?**

They don't always. On macOS and Linux, a `ProxyCommand` run by Claude Desktop can lack an environment variable that your login shell doesn't export when Desktop starts, so the command succeeds in your terminal and fails in the app.

Export the variable in a shell startup file, such as `~/.zshrc`, then quit and reopen Desktop.

AWS is a special case. If your shell exports `AWS_SESSION_TOKEN`, `AWS_SECURITY_TOKEN`, or `AWS_CREDENTIAL_EXPIRATION`, the `ProxyCommand` doesn't get the shell's AWS credentials, `AWS_REGION`, or `AWS_PROFILE`. Name a profile with `--profile` in the `aws` command instead.